An elevator-maintenance firm stepped its server back to a version that still supports per-agent tokens, but one ticket-tool entry has vanished and another shows a different scope.

On a self-hosted Claude Managed Agents release with workload authorization grants (WAG, in beta), the operator sets `agent_identity.wag`. Each missing or changed `wag` credential is then replaced by the normal steps: declare the MCP server on the agent with no `auth` field, have the authorization server allow the agent, and add the credential to a vault.

```bash
ant beta:vaults:credentials create \
  --vault-id vlt_011CZkZDLs7fYzm3hXhGLUvx \
  --display-name Tickets \
  --beta managed-agents-2026-04-01,self-hosted-2026-12-01 \
  --auth '{type: wag, mcp_server_url: "https://mcp.example.com/tickets", scope: "tickets:read"}'
```

With the `ant` CLI, `auth` goes in the `--auth` flag, because some releases drop `scope` from standard input with no error. If the scope sent is missing or `null` in the response, delete the new credential and add it again.